**Q: On call and debugging: a Claude Tag domain entry request failed with 400 and there's no error code to search for. Where do I start?**

Check three possible causes in the Claude Tag API (beta, Claude Enterprise organizations only), each of which returns `400` without an error code:

1. The update switches `action` between allow and block but doesn't send `ports`, `methods`, and `path_patterns` in the same request.
2. A list inside `match` is empty or has more than 100 items; the range is 1–100.
3. A path pattern is empty or longer than 1,024 bytes; the range is 1–1,024 bytes.

Read-only entries and full Bundles identify themselves instead, with `domain_read_only` and `domain_limit_exceeded`. Compare your request body against the three checks above, though other causes are possible.